**Q: We're still pinned to Claude Opus 4.6 on Anthropic-managed Google Cloud. I figure the advisor tool only supports the Opus 5 generation there, right?**

Your version is on the list. For the advisor tool on Claude Models on Google Cloud (Anthropic managed), through the Messages API in beta, the Opus entries reach back to the 4.x releases: Claude Opus 4.6, Claude Opus 4.7 and Claude Opus 4.8, along with Claude Opus 5, Claude Opus 5.5 and Claude Opus 5.6. The tool lets a faster executor model consult a higher-intelligence advisor model mid-generation.

One caution if you upgrade: Claude Opus 5.6 is a Covered Model. It requires 30-day data retention, even as the advisor, unless your organization qualifies to use it with zero data retention. Claude Opus 5.5 isn't a Covered Model and can advise the same executors.